Priya runs marketing for a chain of climbing gyms. Her numbers sit in many separate advertising and sales platforms, and she wants to study them across channels while working in Claude, instead of opening each dashboard in turn.

Funnel is a plugin listed in the Claude marketplace on claude.com, and its listing describes it as "Cross-channel marketing analytics across 600+ connectors". Cross-channel means that the analysis spans several marketing channels at once, which is the view Priya lacks. Among the platforms the listing names are Google Ads, TikTok Ads and Shopify.

To get started, she opens the Funnel page at claude.com/marketplace/plugins/funnel and uses its "Add to Claude" link, which opens in a new tab.